To see how much each Slack member spent on Claude Tag, Claude's product in Slack, query the Claude API's beta cost report at `/v1/organizations/analytics/cost` with `group_by[]=claude_tag_user_id`. Rows identify people by Slack ID (like `U0123ABCDEF`), not by claude.ai user ID. The named rows may fall short of the Claude Tag total, because usage not tied to one person, including `monitoring` and Claude-initiated `proactive` usage, gets a null `claude_tag_user_id`, as does usage from other products. RBAC team grouping (`group_by[]=rbac_group_id`) and the `rbac_group_ids[]` filter can't be used alongside it.

```bash
curl -G https://api.anthropic.com/v1/organizations/analytics/cost \
    -H 'anthropic-version: 2026-10-21' \
    -H 'anthropic-beta: analytics-usage-cost-2026-08-24' \
    -H "Authorization: Bearer $ANTHROPIC_API_KEY" \
    -d 'starting_at=2026-09-01T00:00:00Z' \
    -d 'group_by[]=claude_tag_user_id'
```